**Where a Go tool's schema comes from**

A developer defining a flight status tool might look for the place to pass its input schema. With the beta tool runner in the Anthropic Go SDK there is no such place, because the SDK derives the schema from the tagged struct that the handler accepts. The developer provides only a name, a description and the function:

```go
type FlightInput struct {
    Number string `json:"number" jsonschema:"required,description=The flight number"`
}

flightTool, err := toolrunner.NewBetaToolFromJSONSchema(
    "get_flight_status",
    "Get the status of a flight",
    flightStatus, // handler that accepts FlightInput
)
```

The constructor with this three-argument shape is `toolrunner.NewBetaToolFromJSONSchema`.